**Code review: a model catalog helper for the Claude API PHP SDK**

The pull request adds a helper that lists models and logs rate-limit headers. These comments cover the changes needed before merge.

**1. The loop iterates over the wrong thing.** The draft reads `foreach ($client->models->list() as $model)`. That variable receives pages, because a list call returns a page and iterating it yields pages. Fetch every item with `pagingEachItem()`, or use `getItems()` if the current page is enough:

```php
foreach ($client->models->list()->pagingEachItem() as $model) {
    echo $model->id, "\n";
}
```

**2. One model can be fetched directly.** The helper scans the list to find a known ID. Replace the scan with `$client->models->retrieve($id)`. The context window that the helper wants is the returned model's `maxInputTokens`.

**3. `withRawResponse()` does not exist in PHP.** The HTTP response comes from `->raw`. Its methods accept a single array with camelCase keys in place of named arguments, and `parse()` turns the response into the normal result:

```php
$response = $client->messages->raw->create([
    'model' => 'claude-opus-5-6',
    'maxTokens' => 1024,
    'messages' => [['role' => 'user', 'content' => 'Hello']],
]);
echo $response->getHeaderLine('anthropic-ratelimit-tokens-reset'), "\n";
$message = $response->parse();
```

**4. The beta path needs the same fix.** Switch it to `$client->beta->messages->raw`, and supply `'betas'` as an array key.

**5. Failed calls log no headers.** Values such as `anthropic-ratelimit-requests-remaining` are read with `getHeaderLine()` on success. On an error, take the headers from the exception's `$e->response` in the catch block.